**I figured the Melon music plugin for Claude has a single search tool and nothing for genres. Is that so?**

No, it has three of each. The Melon plugin's Claude marketplace listing names three genre tools: `genre_get_main_genres`, `genre_get_sub_genres` and `genre_get_content`. Going by the names, main genres and sub-genres are fetched by separate tools. On the search side, the listing names `search_content`, `search_get_suggestions` and `search_musicstories`. Search is also among the features the listing describes, which include searching for songs and playlists using Melon charts and trending keywords. Keep in mind that the listing describes the service as currently available in Korean only.